**What text will my team see for the unrestricted-key error? I want it searchable in our wiki.**

The Claude Compliance API returns it as a 400 with type `invalid_request_error`, and `error.details.error_code` is set to `api_key_not_restricted_to_organization`. The message reads:

```text
The Compliance API is on for this organization and off for its parent organization, and this key is not restricted to this organization. Create a new key restricted to this organization.
```

That wording is fine to store for people to search, though it might be reworded later, so let code check the error code. The remedy to list beside it is creating a new Console Admin API key in that organization and resending the request.